For Console Admin API keys (`sk-ant-admin01-...`), the moment of creation decides Compliance API access for good, because a key never gains scopes later. To reach the Activity Feed with `read:compliance_activities`, the key must be created while the Compliance API is on for the Claude Console organization. To reach Safety Cases and Safety Notices, it must be created while the Safety Cases API is available to that organization.